An organization with fewer than four individual contributors (ICs) for every manager, a ratio below 4:1, is labeled top-heavy by a benchmark in Anthropic's human-resources plugin. The same benchmark counts an IC-to-manager ratio anywhere from 6:1 to 10:1 as healthy. These figures belong to the org-planning skill, which handles headcount planning, org design and team structure and is published in the knowledge-work-plugins GitHub repository.